**New spans and trace headers after a Vertex SDK upgrade**

After upgrading Anthropic's TypeScript package for Google Vertex, an app with a registered global tracer provider may see SDK-created spans among its exported traces. Its requests also carry trace context headers from the global propagator. To turn this off, set an environment variable:

```sh
ANTHROPIC_OPEN_TELEMETRY=false
```

Passing `openTelemetry: false` to the client has the same effect. The behavior comes from native OpenTelemetry tracing support, which the Anthropic TypeScript Vertex SDK gained in version 0.21.0 (2026-10-14).